Getting from Metricool setup to a first result in Claude involves several jobs: checking the connection, seeing the connected brands and networks, connecting or reconnecting a network, working out which brand a request refers to, and scheduling a first post. The Metricool Social Media Management plugin groups all of them in one skill, `metricool-get-started`.